Managing AI agents inside an IDE was the same thing as managing real people, according to a project manager who concluded that his management background counted for more than coding ability when building an app. His earlier use of Claude had been office automation, including Jira updates and meeting notes posted to Slack, and the Claude Code CLI was still new to him. He is Kostiantyn Vlasenko, the creator of Respiro, profiled by Anthropic on May 1, 2026.